The contract-review gotchas file in Anthropic's Small Business plugin warns about large PDFs that are truncated mid-analysis. It says that contracts over 20–30 pages often have their most dangerous terms in exhibits, schedules or "Order Forms" at the back. If the PDF is read only up to page 15, for example, key terms are silently missed. An IP (intellectual property) assignment or a liability cap can be among those terms.